From a terminal, two different questions can be asked about a Claude Managed Agents (beta) session. To see which resources are mounted, run `ant beta:sessions:resources list`, and drop an unwanted one with `ant beta:sessions:resources delete`. To see files scoped to the session, including outputs written to `/mnt/session/outputs/`, run `ant beta:files list`; scoping by session needs the beta header `managed-agents-2026-04-01`. All three commands are part of the `ant` CLI.